A developer sketching a Go interface for a beekeeping journal lists what the app must do with hive notes that it stores for Claude: add one, see them all, look up one's details, fetch content and remove one. The draft guesses `Create` for the first operation.

In the Claude API Go SDK, these operations belong to the Files API service at `client.Files`, which has five methods: `Upload`, `List`, `GetMetadata`, `Download` and `Delete`. The guess is wrong, since the method that adds a file is `Upload`, and neither `Create` nor `New` is its name. It takes `anthropic.FileUploadParams`, shown here with `f` as an open file:

```go
meta, err := client.Files.Upload(ctx, anthropic.FileUploadParams{
    File: anthropic.File(f, "hive_notes.txt", "text/plain"),
})
```

The Files API is out of beta, so these calls need no beta header on SDK 1.65.0 or later.